Someone who already had MCP servers set up in Claude Desktop could bring them over to Claude Code with an import command starting April 2, 2025. MCP is the Model Context Protocol, an open standard. The import feature shipped in Claude Code 0.2.36, and the command that performed it was `claude mcp add-from-claude-desktop`.